One bad material lot ended up in shipments to two different buyers. A sales coordinator, short on time, would like to send a single notice addressed to both and list all the affected parts together.

The `ncr-writeup` skill in Anthropic's Claude for Manufacturing plugin rules that out. When a nonconformance affects multiple customers, it writes separate containment entries (the records of where suspect parts are and what to do about them) and a separate notification for each customer, and it never merges them. The skill gives three reasons: the contractual clocks differ, the contacts differ, and one customer must not appear in another's notification. The coordinator therefore works with two sets of entries and two notices, neither of which mentions the other buyer.